Four slash commands, one skill, and one component that runs on the user's own computer together let a Claude user view, annotate, and sign PDFs. The commands are `/annotate`, `/fill-form`, `/open` and `/sign`. The skill is named `view-pdf`, and the component running on the user's computer is labelled "PDF". This set is what the Claude marketplace lists as included in the PDF Viewer plugin.